**Comparing the size limits around a file frame**

Several unrelated limits affect the file frames that Inference hooks (Claude Enterprise only, with file checks in beta) send to an AI security server when a member uploads a covered file.

| Limit | Value | What it governs |
| --- | --- | --- |
| Frame ceiling | 64 MiB | Any frame of any kind, sent uncompressed |
| **Largest file size (MB)** | 30 MiB by default, and an Owner can lower it | The uploaded file |
| Your server's body limit | Often far lower by default | What your server accepts |
| Label read allowance | Reported as `too_large` | Label data or the structure that holds it |

**Relating the first three.** Including content makes a frame about a third larger than the file, so a 30 MiB file yields a request of about 40 MiB. Before an Owner turns on **Send file content**, either the server accepts bodies up to 64 MiB or an Owner lowers **Largest file size (MB)** until file frames fit. For a server that accepts 20 MiB, files need to stay under roughly 15 MiB. That setting leaves prompt frames, which carry conversation transcripts, as large as they were.

**The fourth stands apart.** `sensitivity_labels` with `type` `unreadable` and `reason` `too_large` says that the Microsoft Purview label data took more than the read allows. It has nothing to do with the file size limit.

**Without content.** A file frame that doesn't carry the file is small. Its `content.type` is `not_sent`, yet `sensitivity_labels` is still reported, because it doesn't depend on whether content is present. The server then decides from the rest of the frame by its own policy, for example from the labels alone.